**Q: I switched on auto-allow for Claude Code's sandbox. That means no more prompts for shell commands, right?**

Not quite. Bash sandboxing is the Claude Code feature in which your operating system limits where Claude's shell commands can write files and which hosts they can reach. With auto-allow on, Claude Code approves most sandboxed Bash commands without a prompt, but "most" is not "all." It can still ask about or block some sandboxed commands. Examples include commands that match a Bash deny or ask rule, a top-level `rm` or `rmdir` on a recognized critical path, PowerShell commands, some Monitor commands, commands in plan mode or auto mode, and commands that set a variable first. An occasional prompt is expected behavior.